**Q: In the email-agent demo, I figured all listeners for a new email fire in parallel and one crash kills the sync. Right?**

Neither is the case. In the email-agent demo from Anthropic's claude-agent-sdk-demos repository, listeners are TypeScript scripts tied to an event type such as `"email_received"`. `ListenersManager.checkEvent(event, data)` loops over the loaded listeners, skips those whose `config.event` differs from the event, and for each match creates a new context and awaits the handler. They run one after another.

```typescript
if (listener.config.event !== event) continue;
try {
  const context = this.createContext(listener.config);
  await listener.handler(data, context);
} catch (error) {
  console.error(`Listener ${id} failed:`, error);
}
```

An error thrown by a handler is caught and logged, so the other listeners still run and the email sync does not fail.